Moving a self-hosted agent deployment onto a cloud platform changes how it authenticates: the organization API key and the environment key give way to different credentials there. On one platform you also supply your own worker code, which calls the Environments Work endpoints. That platform is Claude Models on Google Cloud (Anthropic managed). Together with Claude Platform on AWS and the Claude API, it makes up the three platforms where self-hosted Claude Managed Agents worker operations are available, all in beta.